At least 30 days is how long Claude keeps, for safety purposes, a Team or Enterprise conversation that never shows up in the member's chat history and adds nothing to memory. The organization's data retention policies govern such a conversation, and owners can reach it through a data export of the organization. Conversations of this kind are incognito chats.